**Why do examples of downloading from Claude's Files API in TypeScript have `await` twice? Surely the second is redundant.**

Both are needed before you have any bytes. The first `await` resolves `client.files.download()` to a response object, which is not yet the file's content. The second resolves `response.arrayBuffer()`, and that is the step that gives you the content.

```typescript
import Anthropic from "@anthropic-ai/sdk";

const client = new Anthropic();

const response = await client.files.download("file_011CNha8iCJcU1wXNR6q4V8w");
const bytes = await response.arrayBuffer();
```

From there, `Buffer.from(bytes)` produces a Node.js `Buffer` that you can write to disk. This code assumes SDK 0.119.0 or later, where `client.files` is used with no beta header. The Files API isn't available on Amazon Bedrock or Google Vertex AI.